# Post-incident review: a research feature fails in two different ways

**Summary.** An organization admin turned web fetch off on the **Capabilities** page of the Claude Console (platform.claude.com/settings/capabilities), a control that admins gained on October 20, 2026. Web fetch is the tool that lets Claude retrieve a URL. Two services depended on it, and only one raised an alert.

**Service A, Messages API.** Its requests included the web fetch tool, and each one failed with a 400 error. Inclusion of the tool is what triggers the rejection while the setting is off. The alert on HTTP errors fired.

**Service B, Claude Managed Agents.** Its `web_fetch` calls returned an error result to the agent. The team's alert watched only for failed Messages API requests, so this went unnoticed for hours.

**Resolution.** The admin had wanted to limit which sites could be fetched. With web fetch switched back on, the same page accepts allowed or blocked domains for the organization, and the admin used that instead.

**Follow-up findings.**

1. Since October 20, the Managed Agents `web_fetch` tool has followed the organization's domain list. A URL has to pass that list and also the `allowed_domains` or `blocked_domains` list on the agent's tool. A URL reached through a redirect faces the same two checks.
2. Web search has its own settings on that page. The October 20 release notes reported that Managed Agents sessions had followed **Allow web search** since October 6 and the web search domain restrictions since October 14. An agent sees only results that both the organization's restrictions and the list on its `web_search` tool allow.

**Action items.** Monitor `web_fetch` error results in Service B, and compare each agent's domain lists with the organization's lists.